**Do I need separate factory calls for JSON nulls, numbers, arrays, and objects in the Anthropic Java SDK, or will plain Java collections do?**

One method covers all of them. `JsonValue.from(...)`, on `com.anthropic.core.JsonValue`, is the most straightforward way to create a JSON value. It accepts primitives such as `null`, `true`, `42`, and `"Hello World!"`. A `List` becomes a JSON array, a `Map` becomes a JSON object, and the two can be nested arbitrarily:

```java
import com.anthropic.core.JsonValue;
import java.util.List;
import java.util.Map;

JsonValue nullValue = JsonValue.from(null);
JsonValue booleanValue = JsonValue.from(true);
JsonValue numberValue = JsonValue.from(42);
JsonValue stringValue = JsonValue.from("Hello World!");

// ["Hello", "World"]
JsonValue arrayValue = JsonValue.from(List.of("Hello", "World"));

// { "a": 1, "b": 2 }
JsonValue objectValue = JsonValue.from(Map.of("a", 1, "b", 2));

// { "a": [1, 2], "b": [3, 4] }
JsonValue complexValue = JsonValue.from(Map.of("a", List.of(1, 2), "b", List.of(3, 4)));
```